No prompt edits have been made yet to a theatre's Claude-powered ticketing chatbot, but the box-office lead would like to browse how it handled the eval questions. The developer wonders whether a viewable report must wait until after the first change.

It doesn't have to wait. In eval hill-climbing (`/claude-api hillclimb`), the report builder comes in full and lite versions, and either can be run on the flow directory as soon as the baseline, the unmodified app's run, is finished. With only a single variant on disk, meaning just `baseline/` or no `_state.json` yet, the full viewer shows only the Evals and Transcripts tabs. The missing Summary tab is expected: it auto-hides until there is a second variant to compare. The box-office lead can look through the two visible tabs today.